`requests` `timeout=(c, r)` and `httpx.Timeout(n)` are per-chunk read timeouts in Python, and they reset with every byte received. When a client polls Claude Managed Agents events over raw HTTP, a trickling connection can therefore block indefinitely under either setting. A hard deadline has to be tracked at the loop level, with an explicit exit:

```python
import time

deadline = time.monotonic() + 300
while True:
    if time.monotonic() > deadline:
        break
    ...  # read or poll events here
```

The 300 seconds are only an example. The SDK's `sessions.events.stream()` and `sessions.events.list()` are preferred over hand-rolled HTTP.